An open-source maintainer is adding Claude to a changelog-writing tool that people will run on laptops and on servers. The first draft of the setup screen has a single box labeled "secret", and a contributor asks whether that is the only way in.

Claude Platform offers three credential options: an API key, an interactive OAuth login, and Workload Identity Federation (WIF). Each suits different cases, so the maintainer should compare them for each place the tool will run before settling on the one box.

Supporting more than one option raises further questions, and the WIF reference answers them. It sets out the credential precedence order, meaning which credential takes priority. It also defines the schema of the profile configuration file and the layout of the configuration directory.